`ide` is the name of the local MCP (Model Context Protocol) server that the Claude Code VS Code extension runs. The Claude Code CLI uses it to connect to VS Code. Users don't configure this server, so it is hidden from the `/mcp` command. One group still has to plan for it: an organization that allowlists MCP tools with a `PreToolUse` hook needs to account for the `ide` server's tools in that hook.